The Claude Managed Agents Quickstart is described in the examples bank of Anthropic's launch-your-agent skill as "the minimal four-call launch". According to that file, collected 2026-06-14, the Quickstart also points readers to a command to run inside Claude Code:

```
/claude-api managed-agents-onboard
```

The bank lists the Quickstart among its other references and notes that live sources take precedence over its own contents.